**Sending events to a session and listing them from Go**

The Claude API path /v1/sessions/{session_id}/events works in both directions for a Managed Agents session: POST sends events in, and GET lists the session's events. Sending produces an `*anthropic.BetaManagedAgentsSendSessionEvents`, while listing produces a `*pagination.PageCursor[anthropic.BetaManagedAgentsSessionEventUnion]`. Go programs reach these through the Anthropic Go SDK's beta methods `client.Beta.Sessions.Events.Send` and `client.Beta.Sessions.Events.List`.

```go
// sendParams is an anthropic.BetaSessionEventSendParams
sent, err := client.Beta.Sessions.Events.Send(ctx, sessionID, sendParams)

// listParams is an anthropic.BetaSessionEventListParams
page, err := client.Beta.Sessions.Events.List(ctx, sessionID, listParams)
```